A graduate student is preparing a project in which several AI agents work together. She is looking for example code to read, and she is curious about teams that have to work with limited time and budget.

Two Jupyter notebooks in the Building Effective Agents Cookbook have multi-agent topics in their titles. The cookbook is found at `patterns/agents` in the GitHub repository anthropics/claude-cookbooks, and both files are linked from the Getting Started list of its README:

- `async_multi_agent_orchestration.ipynb`, titled "Async Multi-Agent Orchestration"
- `latency_multi_agent.ipynb`, titled "Multi-Agent Teams Under Latency Pressure and Budgets"

The second title names latency pressure and budgets, which matches her question about time and budget limits. The first names async orchestration of multiple agents. She can open either file directly in the `patterns/agents` folder.